**Does the Zoom plugin's Windows raw video sample print a log line for every frame it receives?**

It does not. The frame callback in that example, `onRawDataFrameReceived`, logs once every 30 frames, which works out to roughly once a second at 30fps. It also returns immediately if the frame pointer is null:

```cpp
if (!data) return;
// ...
if (frameCount % 30 == 0) {
    // logs frame number, width x height, and rotation
}
```

Status changes are logged in a separate callback, `onRawDataStatusChanged`, which switches on a `RawDataStatus` value. It has cases for `RawData_On` and `RawData_Off`, printing "[VIDEO] Raw data ON" or "[VIDEO] Raw data OFF". The example comes from the raw video capture guide for the Windows Meeting SDK in the partner-built Zoom plugin, part of Anthropic's knowledge-work-plugins repository.